Two questions hold up Wei, a database administrator reviewing a deployment request from a games studio's tooling team. Why does a service that forwards Claude requests need a database, and where is it decided how long a developer's credential lasts after sign-in?

Both answers are in required sections of the Claude apps gateway's `gateway.yaml`. The `store` section configures PostgreSQL, which the gateway uses for device grants and rate-limit counters. The `session` section configures the bearer tokens that the gateway mints, including their secret and their lifetime.

Neither section can be left out, so Wei provisions a PostgreSQL database, and the tooling team sets the token lifetime under `session`. Secrets such as `postgres_url` and `jwt_secret` shouldn't be written into the file directly; they should reference an environment variable or a file.